An organization with a zero data retention (ZDR) arrangement may want to know whether letting Claude read and act on webpages fits within it. For the toolset declared as `browser_toolset_20260801`, the status is eligible, with one qualification: Covered Models are subject to restrictions. That toolset is Claude's browser use tool, whose calls execute against browser automation that the organization's own application operates.